The office administrator of a community theater learns best by watching someone go through instructions step by step. Her nonprofit uses Claude on Team, and she worries about following advice that was meant only for Enterprise. Anthropic's on-demand webinar "Claude for Nonprofits: An Admin's Guide to Data Handling and AI Policy" fits both concerns. It is a live walkthrough of a Claude Academy tutorial titled "Claude for Nonprofits: Data handling and your AI use policy". At every step, the session says whether that step applies to Team, Enterprise or both. She can therefore follow the steps marked for Team or for both, and recognize the ones that are Enterprise only. HIPAA-readiness is one example: the webinar covers where it applies, and it applies on Enterprise only.